**Design note: what the Claude Code `/goal` evaluator is and what follows from it**

The `/goal` command is a wrapper around a session-scoped, prompt-based Stop hook. After a turn, Claude Code sends the goal's condition and the conversation to the configured small fast model, which returns a verdict of not yet met, met, or impossible. Several practical rules come from that construction.

*It inherits hook controls.* Since the evaluator is part of the hooks system, the workspace trust rule for hooks in settings files also decides whether `/goal` can be used. Two settings remove the command: `disableAllHooks` resolving to `true` after settings precedence, and `allowManagedHooksOnly` being set in managed settings.

*It reads and does not act.* The evaluator has no tool calls. A condition such as "each file is under a size budget" can be judged only from evidence that Claude has put into the conversation, because the evaluator cannot go and measure the files.

*It shares the session's provider.* Whichever provider the session is configured for also serves the evaluation. The tokens used for it are an extra charge, billed in addition to main-turn spend.

*Its model setting is shared with other features.* Setting `ANTHROPIC_DEFAULT_HAIKU_MODEL` selects a different model for evaluation. Treat the change as broader than `/goal`: Claude Code consults that variable in every place it uses the small fast model. Once it is set, the `haiku` alias points at the chosen model, and that model also generates session titles and handles some other background tasks.